**Explaining a block to Claude through stderr**

A shell script attached to Claude Code's `Stop` or `SubagentStop` event doesn't have to build JSON to keep Claude working. It can print its explanation to stderr, and Claude will get that message as the justification for continuing, just as it would get the `reason` from `{"decision": "block", "reason": "..."}`. What turns the stderr message into a block is the script's exit status, which has to be exit code 2.

```bash
echo "Lint errors remain. Fix them first." >&2
exit 2
```